# Recipe: send the screen along with the last result

**Problem.** An application uses Claude's computer use toolset (`computer_toolset_20260801`) with `claude-opus-5-6`. Claude returns a batch action, meaning several `tool_use` blocks in one response, and this one ends with `type`. Claude usually closes a batch with `screenshot` so that it can see the outcome before choosing a next step, but here it has not.

**Why the application can fix it.** Claude has no direct connection to the sandbox. The application receives the tool use requests, translates them into actions, captures results such as screenshots and command outputs, and returns them to Claude. Since capturing is already its job, it can take a screenshot without being asked.

**Solution.** Run the batch in order, capture the screen, and add the picture as an extra `image` block on the final result:

```json
{
  "type": "tool_result",
  "tool_use_id": "toolu_01Ppr3sZ3TnE9m6VUu4RyH2K",
  "toolset_name": "computer",
  "content": [
    { "type": "text", "text": "OK" },
    {
      "type": "image",
      "source": {
        "type": "base64",
        "media_type": "image/png",
        "data": "iVBORw0KGgo..."
      }
    }
  ]
}
```

The result still carries `"toolset_name": "computer"`, because a member tool result that omits it is rejected. The earlier actions in the batch get their own `tool_result` blocks in the same `user` message.

**Effect.** Claude receives the current state of the screen with every batch. Compared with waiting for Claude to request a screenshot, one round trip is saved.

**Variation.** The other way to get a fresh view after each batch is prompting: say in the system prompt that every batch should end with a screenshot. That approach asks Claude to request the image, while the extra `image` block is supplied by the application's own code.